**Values of `wslInheritsWindowsSettings`**

`wslInheritsWindowsSettings` is a Boolean Claude Code managed setting, and its default is `false`. With `false`, Claude Code on WSL reads managed settings only from `/etc/claude-code`. With `true`, it reads them from the Windows policy chain, and it uses `/etc/claude-code/managed-settings.json` and the files in `/etc/claude-code/managed-settings.d/` only when no Windows admin document is present. The key does nothing on native Windows.

```json
{
  "wslInheritsWindowsSettings": true
}
```